Wanting the Claude API to handle context management within ordinary requests points to compaction at a token threshold. Other needs point elsewhere. Consider an agent that must go on working while its history is summarized, or one whose latest turns have to survive along with their thinking, or one that picks the moment of summarization itself. For these the choice is compaction on demand. Both options for server-written summaries are in beta.